Nadia, a technical writer, keeps her house style rules in a text file and wants them in Claude's system prompt during ordinary back-and-forth sessions in Claude Code. She remembered reading that the options for loading a system prompt from a file worked only in print mode, so she pasted the rules into her first message each time.

The documentation did once say print mode only. With Claude Code 2.1.69 (March 5, 2026), it was clarified to say that both of these flags work in interactive mode:

- `--append-system-prompt-file`
- `--system-prompt-file`

The release listed this as a documentation improvement: the wording was corrected to match how the flags work. Nadia can therefore start an interactive Claude Code session with either flag and her style file, and stop pasting the rules by hand.